Keeping its repository cleanly Apache-2.0 is the reason the m5-onboard skill, part of Anthropic's cwc-makers plugin, leaves one GPLv2+ dependency out of its tree. That code lives in the environment the user manages with pip and is listed in `requirements.txt`. The skill tests for it with `importlib.util.find_spec("esptool")` and launches it through the current interpreter as `[sys.executable, "-m", "esptool", ...]`. The dependency handled this way is `esptool`, which flashes firmware to the M5Stack device.